A founder who handles her startup's sales herself has never linked her calendar to Claude. She wonders whether she can still get a briefing for this week's prospect calls.

She can. The weekly-prep-brief skill in the Common Room plugin has a second path for getting meetings when no calendar is connected, and on that path Claude asks the user directly. The skill gives the wording:

"To build your weekly prep brief, I'll need your upcoming external calls. Please list them: company name, date/time, and attendee names."

She answers with those three details for each call. Her list takes the place of the meetings that the `~~calendar` connector would otherwise fetch, and the skill's remaining steps follow: confirming the list, researching each meeting and compiling the brief.